SEP-2640, the Model Context Protocol (MCP) Skills Extension proposal created on 2026-04-23 and now Final, listed inconsistent ad-hoc solutions among its motivations. With no convention in place for serving skills over MCP, several independent implementations had each invented their own `skill://` URI structure. Their semantics diverged on three points: authority, path, and sub-resource addressing. The proposal defined a common convention in which each file of a skill directory is exposed as an MCP resource.